When Claude in Claude Code reads through many files just to learn where a symbol is defined or used, a language server can help. Connected to one, Claude navigates by symbol and sees live type errors, which is useful in typed languages and in big codebases where grep runs slowly or matches imprecisely. This connection is the code intelligence feature, and the step to take is installing the code intelligence plugin for the language you work in.